A property manager who runs her scheduling through an AI agent notices a gap: the agent can draft notes and sort requests, but tenants who want to text or phone someone have no number that reaches it. She wonders whether an agent can have a line of its own.

AgentPhone is a connector listed in the Claude marketplace for this purpose. Its tagline is "Phone numbers for AI Agents", and its listing states that it gives AI agents their own phone line. With that line, the agent can message and call through tools that the connector exposes. To start, she opens the AgentPhone listing at claude.com/marketplace/plugins/agentphone, chooses Add to Claude, and connects with an AgentPhone account.